Finance and IT teams that already run tools like CloudZero or Datadog Cloud Cost Management can view Claude usage and cost there, next to their other cloud and AI spending. They can narrow what they pull using four filters: model, product, team and date range. The programmatic source of this data, as Anthropic described it on July 2, 2026, is the Analytics API for Claude Enterprise.